Hannah is a senior reviewer on a data team. When she leaves a review on a pull request, she wants it to stand until she or another lead clears it. With an agent now active on the team's pull requests, she asks whether it could set her review aside.

For PR Steward in an Anthropic-hosted environment, dismissing a review is not among the requests that Anthropic's service refuses. The service does refuse a session's request to approve a pull request, but it allows a dismissal and leaves that to GitHub.

The limit Hannah wants is set with GitHub's branch rules. In a classic branch protection rule, for example, the setting is **Restrict who can dismiss pull request reviews**. Branch rules give this control only on the branches that have rules, so her team needs to apply one to each branch where her reviews should hold.